After a law firm reshuffles its assistants, the office administrator needs the line assignments on one person's extension rearranged, with one stale entry removed. Zoom calls these line keys, and the Zoom Phone API manages them per extension. The Zoom plugin in Anthropic's knowledge-work-plugins repository lists three Line Keys operations:

```
GET    /phone/extension/{extensionId}/line_keys               listLineKeySetting
PATCH  /phone/extension/{extensionId}/line_keys               BatchUpdateLineKeySetting
DELETE /phone/extension/{extensionId}/line_keys/{lineKeyId}   DeleteLineKey
```

`listLineKeySetting` gets line key position and settings information for the extension. `BatchUpdateLineKeySetting` uses the same path to update positions and settings as a batch, which suits the rearranging. The stale entry goes through `DeleteLineKey`, the only one of the three that needs a `lineKeyId` as well as the `extensionId`. All paths sit under `https://api.zoom.us/v2`, and the path segment is singular: `extension`.